The "Classification with Claude" folder in Anthropic's claude-cookbooks GitHub repository, located at `capabilities/classification/`, lists three items as its contents:

- `guide.ipynb` is the main tutorial notebook.
- `data/` holds data files for examples and testing.
- `evaluation/` holds the evaluation scripts.

These files support a guide that teaches how to use Claude for classification tasks.